A turn-based strategy game lets Claude play an opponent that makes precisely one move per turn through tools such as `move_unit` and `build`. On Claude Fable 5, this setting delivered that:

```json
"tool_choice": {"type": "any", "disable_parallel_tool_use": true}
```

`any` demanded at least one tool and the flag allowed at most one. After a move to Claude Fable 5.2, the request fails with a 400. This "exactly one" combination, with either `any` or `tool`, is gone on Claude Fable 5.2 and 5.1, Claude Mythos 5.2 and 5.1, Claude Opus 5.6 and 5.5, and Claude Sonnet 5.6 and 5.5.

The upper limit survives with `auto`:

```json
"tool_choice": {"type": "auto", "disable_parallel_tool_use": true}
```

This means at most one call, possibly zero. The game prompts Claude to make a move and retries any turn with no tool call.